**Q: My understanding is that onboarding in Anthropic's Small Business plugin finishes by pointing you to something else to try. True?**

True. The last item in the happy-path pass criteria for smb-onboard, the plugin's onboarding skill, requires Claude to offer a next skill naturally at the end.

The example transcript shows one such offer. The made-up owner runs a hardware store and listed slow-paying contractors among her top headaches. After saving her business profile and naming the weekly check-in phrase, Claude asks, "Want to try the invoice reminder skill right now?" and tells her to start it by saying "invoice chase."